**I'm an Owner of our Claude organization and can't find a separate "plugin sharing" switch. Where is it?**

There isn't a separate one: plugin sharing uses the same settings and toggles as skill sharing. Owners and Primary Owners of Team and Enterprise organizations control it at Organization settings > Plugins & skills, on the "Policy" tab.

Toggle on Skill sharing to allow sharing between specific people. Toggle on Share with groups to allow sharing with groups, which is available on Enterprise plans. If you have custom roles, also enable the Share skills with groups capability in the custom role. The Publishing setting on the same tab does a different job: it lets users publish plugins to the organization library.